**Three distinctions in the catalog-listings skill**

The catalog-listings skill instructs Claude on listing content for the merchant agent in Anthropic's `anthropics/commerce-agents` repository. Several of its rules separate two things that look alike.

| Pair | First | Second |
|---|---|---|
| Search row and record | A row from `search_listings` identifies candidates | The record from `get_listing` holds what an edit rests on |
| Review line and description claim | Praise in a review is evidence about the item | A claim in the description is not made out of that praise |
| Buyer words and filler | A capacity, a material or a size is brought forward in the title | Filler that carries none of those words is dropped |

**Search row and record.** The attributes, description and review snippets behind an edit are in the record and not in a search row, so the skill requires a `get_listing` call before any edit is proposed. An audit uses both tools in order. It begins with `search_listings`, given an empty query and the quality filter, and continues with `get_listing` on the candidates. Each candidate is then checked for the same four problems: a category the record contradicts, missing attributes, no image where that type usually has one, and a description too thin to search on.

**Review line and description claim.** Review snippets tell Claude something about the item, and the skill treats them as evidence. It also says that "a line of review praise stays a review line and does not become a claim in the description."

**Buyer words and filler.** In this skill, search-friendliness is a matter of which record facts the title carries. The test for a word is whether a buyer would type it. Titles are improved by moving such words forward and removing filler that contains none of them.